**Three cases a memory reader should plan for**

A long text file, an enormous one and a picture each need attention in a client-side handler. For text beyond 16,000 characters, Claude's tool description promises truncation, so ranged follow-up reads are likely. For more than 999,999 lines, the recommended response is an error: "File {path} exceeds maximum line limit of 999,999 lines." For paths ending in `.png`, `.jpg` or `.jpeg`, the description tells Claude that images are displayed, so such requests should be expected. All three arrive through `view` in the Claude API memory tool (`memory_20250818`).